**`not_claimed`**

`not_claimed` starts the text of the error result that a prompt gets when Claude Code refuses a claim on a `SpareProcess`, the alpha handle from `prewarm()` in TypeScript Agent SDK v0.3.282 or later. Refusals happen, for example, for a folder that doesn't exist or one whose project settings set `env`, `agent`, or `model`. After that error result, the query returned by `claim()` throws, so wrap its loop in a try block to continue.

```typescript
const q = spare.claim({ prompt: "Hello", options: { cwd: "/work/project" } });
try {
  for await (const message of q) {
    console.log(message);
  }
} catch (err) {
  console.error(err);
}
```